**Reference card: the vocabulary of mid-conversation tool changes (Claude API, beta)**

**Mid-conversation tool change.** An explicit statement by the application, placed as a content block on a `{"role": "system", ...}` message appended to `messages[]`, that the tool set differs from here on. Applications send one when they switch modes, when a resource comes online, or when they withdraw a capability. Supported models are Claude Opus 5, 5.5, 5.6 and 4.8; Claude Fable 5, 5.1 and 5.2; Claude Mythos 5, 5.1 and 5.2; Claude Sonnet 5.5 and 5.6; and Claude Haiku 5.5. Claude Sonnet 5 is not supported.

**`tool_addition` and `tool_removal`.** The two current block types. The SDKs provide their types on `client.beta.messages`.

**Beta header.** Either `inline-tools-2026-09-15` or `mid-conversation-tool-changes-2026-07-01`. Earlier previews used another header and other block shapes, and both of those are deprecated.

**`tool_reference`.** A pointer to a tool by name. A tool added this way must already be declared in `tools[]`, with `"defer_loading": True` if it starts hidden.

```python
{"type": "tool_addition", "tool": {"type": "tool_reference", "name": "get_forecast"}}
```

**`tool_definition`.** A full definition carried inside a `tool_addition`, written `"tool": {"type": "tool_definition", "definition": {...}}`. It requires `inline-tools-2026-09-15`. When the name matches an existing tool, the new definition takes over for the remainder of the conversation while `tools[]` is left untouched. The computer use and browser use tools are excluded during the beta: declare them in `tools` and add them by reference.

**Tool search.** A separate server-side tool, easily confused with this feature. It serves discovery, meaning that Claude finds the relevant tools in a large library by itself. Mid-conversation changes serve control, meaning that the application makes the decision and announces it.